# Annotated listing: an inventory lookup streamed from Claude in PHP

This listing sends a tool-use request to the Claude API as a stream and ends with one complete message object. It needs the Anthropic PHP SDK v0.5.0 or later. `$client` is the SDK client, and `$tools` holds the tool definitions. The numbered comments match the notes below.

```php
use Anthropic\Lib\Streaming\MessageAccumulator;

$stream = $client->messages->createStream(
    model: 'claude-opus-5-6',
    maxTokens: 64000,
    tools: $tools,
    messages: [['role' => 'user', 'content' => 'Check the stock level of item A-100']],
);

$accumulator = MessageAccumulator::forMessages();          // 1
foreach ($stream as $event) {
    $accumulator->accumulate($event);                      // 2
}
if (!$accumulator->isComplete()) {                         // 3
    throw new RuntimeException('The stream ended early');
}

$message = $accumulator->message();                        // 4
echo $message->usage->outputTokens, "\n";                  // 5
```

1. **Creation.** A static factory method returns the accumulator, the helper that assembles stream events into a message. `forMessages()` serves `$client->messages`; a stream from `->beta->messages` takes `forBetaMessages()`.
2. **Feeding.** The loop has no filter, because each event in the stream is passed to `accumulate()`.
3. **Completeness.** Once the loop exits, `isComplete()` tells whether the whole message arrived. The exception stops the program from acting on a stream that was cut short.
4. **Retrieval.** `message()` is called only after that check, and it returns the assembled message with tool input already parsed.
5. **Usage.** The number of output tokens sits at `usage->outputTokens`. The same message also carries the stop reason.

The listing stops before the inventory tool runs, and one more step belongs in that gap. If the streamed tool input was not valid JSON, the message holds empty input for that call. The application therefore has to validate the input, for example by confirming that it identifies an item, before it executes the tool.